**Q: I've wired up plenty of Zoom OAuth apps, but never the Zoom Phone firmware update rules. What's the scope set for managing them?**

Managing the rules involves five granular scopes. `phone:read:list_firmware_update_rules` goes with "List firmware update rules", and `phone:read:firmware_update_rule` goes with "Get firmware update rule information". For changes, "Add a firmware update rule" takes `phone:write:firmware_update_rule`, "Update firmware update rule" takes `phone:update:firmware_update_rule`, and "Delete firmware update rule" takes `phone:delete:firmware_update_rule`. Each exists in an `:admin` and a `:master` form, such as `phone:write:firmware_update_rule:master`, and none is listed without a suffix. The oauth skill of the Zoom plugin for Claude, in anthropics/knowledge-work-plugins, keeps this table in `granular-scopes.md`.